Why might responses from `claude-opus-4-8` (Claude Opus 4.8) look slightly different after a long stretch of consistent behavior, when the request still names the same ID? Changed weights can be ruled out, because the weights for any Claude model ID are fixed. The components around the model are not fixed, and altering them occasionally causes small observable differences. The most probable explanation is an update to the serving infrastructure.